**I added `claude-opus-5` to `available_models` in our manifest, and it still isn't in the Outlook model menu. Did I miss something?**

Yes, if your LLM gateway uses `gateway_api_format: anthropic`. Claude for Outlook won't put a model ID in its menu when the only place that ID shows up is the `available_models` key, whether that key is in your manifest or in your bootstrap response. The ID has to come back from the gateway. Add the model to the gateway as `claude-opus-5`, and make sure the response to `GET /v1/models` includes that ID when the request carries one of your users' tokens.